**Q: My sandbox shut down while the user was away from the chat. I assume everything the agent built is gone, and that I need to send the files again? This is self-hosted Claude Managed Agents on Docker Compose.**

A stopped sandbox doesn't mean lost files. On Docker Compose and on Kubernetes, every session has its own `/workspace` volume, which holds the agent's working directory. A sandbox stops when its session is idle, which is normal behavior, and the next sandbox for that session finds the same files.

When your user comes back, the agent can pick up what it left in `/workspace`, provided that the volume still exists. Volumes do get removed eventually. On Docker Compose, an idle session with no tool call waiting loses its volume 7 days after its last turn, a period that the `.env` variable `CMA_SANDBOX_WORKSPACE_KEEP` controls.